**`claude --resume <session-id> --bg`**

`claude --resume <session-id> --bg` behaves differently since Claude Code 2.1.257. When nothing is running the named session, the command continues that session under its own ID. Earlier versions silently started a copy instead. A copy can still be made, and when that happens Claude Code now announces it.

```bash
claude --resume <session-id> --bg
```